**My provisioning job might run twice, and a teammate may have already added some channels in claude.ai. Will calling the Claude Tag channel setup again throw an error or make a duplicate?**

Neither happens. The Claude API's beta Set Up Slack Channel request, `POST /v1/organizations/claude_tag/slack_channels`, can be repeated safely. When the Slack channel is already set up for Claude Tag, the endpoint returns the existing channel. It doesn't matter how the channel came to be set up: someone may have done it in claude.ai, Claude's first use in the channel may have done it, or an earlier API request may have done it. Your job can send the request for every channel on its list without first checking which ones exist.